**Q:** With the math-olympiad skill's Presentation Pass Prompt, I give it to a brand-new subagent that never saw how the proof was found, and that subagent isn't supposed to re-check the proof. Have I got that right?

**A:** Yes, on both counts. The prompt, from presentation_prompts.md in the math-olympiad plugin (Anthropic's claude-plugins-official repository), is meant to be pasted to a fresh subagent along with the verified proof, and that subagent must not have discovery context. The prompt opens by telling it: "You are given a verified, correct proof. Your job is not to check it — it is correct." Its job is to find the cleanest presentation. The prompt explains why: "The order it was discovered in is almost never the order it should be read in."